**How do I see what Claude Tag has saved about a channel, and fix it when it's wrong?**

Ask Claude in the Slack channel to list everything it has saved to memory:

```text
@Claude what do you remember about this channel?
```

If an entry is wrong or stale, tell Claude to update or forget it. Anyone in the channel can read and change channel memory, so you can do this yourself.

After making a correction, have Claude record the fix. Saying "Update your memory for this channel so this doesn't happen again" turns a one-time fix into a standing one. That explicit request matters because Claude Tag decides what to save and may not keep something said in passing.